A Model Context Protocol (MCP) 2026-07-28 client that attaches a progress token to a tool call puts it with the request metadata, while the `arguments` object holds the tool's own inputs. In a `tools/call` request that means the token sits in `params._meta`, the object that also contains the protocol version, client info and client capabilities under their `io.modelcontextprotocol/` keys. The key for the token is `progressToken`.

```json
{"_meta": {"io.modelcontextprotocol/protocolVersion": "2026-07-28", "io.modelcontextprotocol/clientInfo": {"name": "ExampleClient", "version": "1.0.0"}, "io.modelcontextprotocol/clientCapabilities": {}, "progressToken": "oivaizmir"}, "name": "build_simulation", "arguments": {"city": "Micropolis"}}
```